**Swapping out a controller that is already installed**

Months ago, Imran applied the Agent Sandbox controller to a test cluster with `kubectl apply`. The cluster, which is not on GKE, will now host self-hosted Claude Managed Agents sandboxes, and `install-agent-sandbox.sh` declines to touch the old controller.

The flag `--replace` puts the script's version in place of a controller installed with the script or with `kubectl apply`. It also finishes a first run that stopped part way. A controller that Helm or another tool manages must be changed with that tool alone.

`--replace` installs without looking, even over a newer release or beside a controller in another namespace, so Imran looks first:

```sh
kubectl --context CONTEXT get deployments --all-namespaces
```

He then dry-runs the manifest against the cluster and confirms that it still serves every API version that other applications use. If the cluster refuses an object, he does not use `--replace`.